**I'm scripting our workload identity federation setup for the Claude API. My understanding is that anything under `/v1/organizations/federation_rules` needs an OAuth token, even the calls that only touch a rule's workspaces. Have I got that right?**

Yes. All of the Claude API's federation rule endpoints share one requirement: an OAuth access token with the `org:admin` scope. That covers creating, listing, getting, updating and archiving rules, and it also covers the three workspace endpoints that add, list and remove a rule's workspaces. Admin API keys are not accepted on any of them. The token can come from running `ant auth login --scope org:admin`, or from a workload identity federation rule.